**I'm new to administering Claude Enterprise. A lot of our people work in standalone chats that never go into a project. My understanding is that those can be tagged too if an Owner permits it. Have I got that right?**

You have. In Project tags, the feature for eligible Claude Enterprise organizations that attaches codes like a charge code or client-matter number to work in Claude, an Owner can also let people tag chats and sessions outside projects. Despite the feature's name, then, tagging isn't confined to projects. Allowing it for chats and sessions outside projects is an Owner's choice, and nothing about tags changes at all until an Owner selects Create tag in Organization settings > Organization > Tags.